**Claude Code's sandbox lets commands write anywhere in my project folder. Can I carve out one subfolder they can't modify?**

Yes, with `sandbox.filesystem.denyWrite`. It stops sandboxed commands from writing to the paths you list, even when a path sits inside a directory that is otherwise writable.

The value is an array of path strings using the sandbox prefixes: `/` for absolute paths, `~/` for your home directory, and `./` for the project root in project settings. It's unset by default, you can place it in user, project, local, or managed settings, and entries from every scope the session loads are merged. In `.claude/settings.json`:

```json
{
  "sandbox": {
    "filesystem": {
      "denyWrite": ["./src"]
    }
  }
}
```